The base URL for organization-level routes on Claude Models on Google Cloud (Anthropic managed) ends in `/claudeOrganization/invoke`. HTTP requests that manage telemetry destinations, such as cURL calls that add an OTLP endpoint for spans, use that base URL with Google Cloud credentials. The `ant` CLI works with the same Google Cloud credentials, under two conditions: skip `ant auth login`, and clear CLI credentials such as `--profile` and `ANTHROPIC_API_KEY`.